**Briefing: "Build a production-ready agent with Claude Managed Agents"**

Code with Claude includes a session titled "Build a production-ready agent with Claude Managed Agents." Its page on claude.com describes it as "A hands-on build session for Claude Managed Agents," which means that participants do the building themselves during the session.

*Subject.* The product at the center of the session is Claude Managed Agents, which participants use to build and deploy their agent.

*Starting point and goal.* Participants begin from scratch. The stated result is a deployed agent that the session description calls production-ready.

*Order of work.* The description sets out two stages. Deployment of the agent comes first. Debugging and monitoring follow, and both are carried out live in the developer console.

*Wording of the description.* The page addresses participants directly: "You'll deploy a production-ready agent from scratch, then debug and monitor it live in the developer console."

*Recording.* The session page carries a "Watch recording" prompt and is located at https://claude.com/code-with-claude/session/ldn-build-a-production-ready-agent-with-claude-managed-agents.